Lucía, a backend developer at a travel booking site, divides failed traces by successful traces and gets an alarming failure share. Meanwhile an automated test that pings the site from one city has started failing. Both seem to confirm an outage.

The `incident-investigate` checklist in Anthropic's claude-tag-oncall plugin doubts both. Traces and some log indexes are sampled, meaning only part of the traffic is kept, and error paths are often sampled at a higher rate than success paths. Its rule is direct: "Don't compute ratios across differently sampled sources." Lucía's share may reflect the sampling rates more than real failures.

The failing ping is a synthetic check, generated traffic sent from a probe location. According to the checklist, a synthetic check failing from one probe location is a probe problem until a second location or a real-user signal agrees.